A real estate listing generator wraps each call in backoff logic that waits for 429 and 529 errors. During busy hours the backup model was clearly saturated, yet that logic never fired, and agents saw refusals.

This is how server-side fallback works. The feature retries a refused request on another model and is in beta (`server-side-fallback-2026-07-01`) on the Claude API and Claude Models on Google Cloud (Anthropic managed). A 429 or 529 error from the fallback model isn't passed to the caller. The caller receives the previous model's refusal, and `stop_details.recommended_model` names the fallback model that was rate limited or overloaded.

The generator should therefore inspect refusals for that field as well as catching errors. The error handler is still needed: once the fallback attempt has started, a server error comes back to the caller as it would on a direct request.